`allowed_hosts` lists the hosts that get a Bundle credential in the Claude Tag API (beta, Claude Enterprise only). For an `oauth2_jwt_bearer` credential, which trades a signed JWT for an access token, the list can omit the token endpoint's host, because Claude Tag sends that request and Claude does not. One rule does call for a specific entry. If the token response has an `instance_url`, as Salesforce's does, the access token goes only to that URL's host. List that host in `allowed_hosts`, or no request gets the token.